Approval alone doesn't let a platform move ahead with a customer's Enterprise Frontier Safeguards (EFS) onboarding: two features, `storage` and `human_review_exemption`, must also be `active`. Earlier, while Anthropic is still deciding, the customer's requests stay out of the workspace with EFS on until the platform looks again. The undecided state appears as `pending` and the approved state as `active` in the user profile's `programs.efs.status` field, named `Programs.Efs.Status` in C# and Go.